`claude_code.cost.usage` is a metric that Claude Code's telemetry emits. In the console output shown in Kashyap Coimbatore Murali's Claude Code ROI guide, its descriptor looks like this:

```
descriptor: {
  name: 'claude_code.cost.usage',
  type: 'COUNTER',
  description: 'Cost of the Claude Code session',
  unit: 'USD',
  valueType: 1
},
```

Each data point carries the attributes `user.id`, `session.id` and `model`. The resource attributes printed above the metric include `service.name`, set to `claude-code`, and a `service.version`, which was `1.0.17` in the guide's example.